# Timeline of One `meeting.rtms_started` Webhook

This sequence traces a single event through the webhook handler in the Zoom plugin's RTMS bot example. The Zoom plugin is a partner-built Claude plugin, and RTMS stands for Real-Time Media Streams, the WebSocket feeds of meeting media that the bot subscribes to.

**The host acts.** During a meeting, the host clicks Apps, selects the RTMS app and clicks Start RTMS. Had RTMS been triggered through the REST API, the resulting webhook would be the same `meeting.rtms_started`.

**The request arrives.** Zoom's POST reaches an Express route at `/webhook`. The handler reads two headers, `x-zm-signature` and `x-zm-request-timestamp`.

**The signature is checked first.** A message is built from the timestamp and the body, hashed with HMAC-SHA256 using the webhook secret token, prefixed with `v0=` and compared with the received value:

```javascript
function verifyWebhookSignature(body, signature, timestamp) {
    const message = `v0:${timestamp}:${JSON.stringify(body)}`;
    const hmac = crypto.createHmac('sha256', WEBHOOK_SECRET_TOKEN);
    const computed = 'v0=' + hmac.update(message).digest('hex');
    return crypto.timingSafeEqual(
        Buffer.from(signature),
        Buffer.from(computed)
    );
}
```

An invalid signature ends the request with a 403.

**The handler acknowledges.** For a valid request it sends 200 at once, because, according to the example, Zoom expects a 200 within 3 seconds.

**The event is processed afterward, asynchronously.** The handler pulls `uuid`, `signaling_url`, `media_url` and `session_key` out of `event.payload.object`.

**The connection begins.** The meeting UUID is looked up in `pendingConnections`, a Map of code waiting on webhooks. A stored waiter is resolved with the connection details; if none is found, the handler calls `connectToRTMS` itself.